When an application needs a stateful agent managed on the server, with Anthropic executing the tools, the agent's configuration persisting and every session getting its own sandbox, the matching surface is Claude Managed Agents (beta). When it instead sends one-off requests, streams a chat, calls tools, processes batches, caches prompts, asks for structured outputs or runs an agent loop of its own design, the fit is the Messages API, the primary surface for building with Claude.